"Something felt off, but I can't say what." That is how Priya, a team lead in customer support, sums up a session in which Claude helped her draft a refund policy. She wants a way to sort her unease into specific questions.

The AI Fluency framework from Claude Academy's AI Fluency Framework Foundations course offers one. It divides Discernment, the competency of evaluating AI work, into three types:

- **Product Discernment:** evaluating the quality of AI outputs.
- **Process Discernment:** assessing how the AI approached the task.
- **Performance Discernment:** evaluating how the AI behaved during the interaction itself.

Priya can go through them in turn. She asks whether the policy text is good, whether Claude's approach to building it was sound, and whether Claude's behavior in the conversation worked for her.